Email, cloud storage and the office suite are three separate categories in the Enterprise Search plugin from anthropics/knowledge-work-plugins, written in plugin files as the placeholders `~~email`, `~~cloud storage` and `~~office suite`. Their alternatives differ: Dropbox is offered for cloud storage, Google Workspace for the office suite, and nothing further is listed for email. What the three have in common is their included server, which in every case is Microsoft 365.